**Q: Why do leftover Secrets matter when I set up a Claude Enterprise MCP tunnel again in the namespace of one we removed?**

Setup keeps a certificate authority (CA) that it finds in the namespace. When you reuse a removed install's namespace, `kubectl create namespace mcp-tunnel` reports `AlreadyExists`, and that's your cue to look:

```bash
kubectl -n mcp-tunnel get secrets
```

The error is harmless only if the list has no Secret of the removed install from before this step. If it has one, choose another install name that contains `mcp-tunnel`, then create the namespace and the connect token's Secret again under that name. Delete the `tunnel-connect` Secret from the old namespace if this step created one there.